A treasury clerk choosing wallets for a data pull in Tres Finance types "the ops wallet", forgetting that two wallets have similar names. He worries that the wrong one will be picked.

The `tres-data-collection-commit` skill in the TRES Finance plugin for Claude Code lets users answer conversationally, with replies such as "the three Ethereum ones", "Treasury Hot and Cold Storage" or "IDs 123, 456, 789". It tells Claude to resolve the reply to a list of internal account `id` values and never to call the mutation with an unresolved name. That mutation, `triggerCommit`, starts the collection and takes wallet IDs in its `internalAccountIds` variable.

For an ambiguous reply like the clerk's, where a named wallet cannot be confidently resolved, the skill tells Claude to ask the user to clarify instead of guessing.